A student's homemade address filter passes `' file:'` with a leading space, and she wants a better starting point. The example `urlPolicy` for the beta browser toolset (`browser_toolset_20260801`) in the Anthropic TypeScript SDK closes that gap:

```ts
import { ToolError, type BetaURLPolicy } from '@anthropic-ai/sdk/helpers/beta/toolsets';

export function examplePolicy(allowedHosts: string[]): BetaURLPolicy {
  const hosts = allowedHosts.map((entry) => entry.trim().toLowerCase().replace(/\.$/, '')).filter(Boolean);
  return (_ctx, url) => {
    if (/[\s\x00-\x1f\x7f]/.test(url)) {
      throw new ToolError('blocked: the address contains whitespace or a control character');
    }
    const withScheme = /^[a-z][a-z0-9+.-]*:/i.test(url) ? url : `https://${url}`;
    const { protocol, hostname: host } = new URL(withScheme);
    const onAllowedHost = hosts.some((h) => host === h || host.endsWith('.' + h));
    if (!['http:', 'https:'].includes(protocol) || !onAllowedHost) {
      throw new ToolError(`blocked: ${url} is not on an allowed host`);
    }
  };
}
```

Whitespace and control characters are refused first, since a browser or a `trim()` drops them before the scheme is read. An address without a scheme gets `https://`, and a parse error from `new URL()` also refuses. Only `http:` or `https:` on an allowed host or its subdomains passes.

This is not a production policy. It treats a bare `localhost:3000` as a scheme and refuses it. A production version must parse addresses as a browser reads them and cover the many spellings of one host or IP address.